**Q: What are the exact tool names that the Microsoft Learn MCP Server exposes? I want to recognize them when my agent calls them.**

The Microsoft Learn MCP Server provides three tools, named in the Microsoft Learn plugin's Claude marketplace listing:

- `microsoft_docs_search`
- `microsoft_docs_fetch`
- `microsoft_code_sample_search`

The names correspond to the three abilities that the listing describes for the server: searching through documentation, fetching a complete article, and searching through code samples. All three names begin with `microsoft_`. Two continue with `docs_`, one ending in `search` and the other in `fetch`, while the third, `microsoft_code_sample_search`, refers to code samples and uses the singular `sample`.